**Managed server vs. org plugin vs. something a user installed: which one wins in Claude Desktop on 3P?**

The managed MCP server wins. Claude Desktop on third-party (3P) ranks the three sources in a fixed order. Managed MCP servers, the MCP (Model Context Protocol) servers that an administrator adds for users, come first and take precedence over the organization's plugins. The organization's plugins come second. Whatever users add themselves, such as their own plugins, skills and local MCP servers, comes last, since both administrator-provided sources take precedence over it. As one example, a plugin that a user uploads doesn't load where your organization's plugin of the same name loads.